`anthropic_beta_agent` is the resource in the Anthropic Terraform provider (beta) that defines a Claude Managed Agents agent. An agent bundles a model, a system prompt, and tools, set through `model`, `system` and `tools`. This example uses the built-in toolset, `agent_toolset_20260401`, with its two web tools disabled:

```hcl
resource "anthropic_beta_agent" "assistant" {
  name = "quickstart-assistant"

  model = {
    id = "claude-opus-5-6"
  }

  system = "You are a concise, careful assistant."

  tools = [
    {
      agent_toolset_20260401 = {
        configs = [
          { web_search = { enabled = false } },
          { web_fetch = { enabled = false } },
        ]
      }
    },
  ]
}
```